**Q: My vendors sell by the case. I assume the inventory planner in Anthropic's small-business plugin always rounds up to a full case?**

Not always. The inventory-planner skill tells Claude to round up to pack size unless doing so overshoots 90 days of cover at the sizing velocity, which is the 28-day sales rate. In that case Claude rounds down and says so.

To check, Claude adds stock on hand to the ordered units, divides by the sizing velocity, and compares the result with the 90-day ceiling. In the skill's example, 38 units on hand plus 240 ordered makes 278 units, about 68 days at 4.1 a day, so rounding up to 6 cases of 40 is fine. Had it landed over 90 days, the order would drop to 5 cases, with the line stating why.